Handing a Zoom video frame to background processing on Linux takes four steps. First the app asks whether a reference can be added, then it adds one, then it places the frame on a queue. Only later, once processing is over, does it release the frame. In the Zoom plugin's Linux Video SDK guide this reference-counting pattern runs on the `YUVRawDataI420* data` passed to `onRawDataFrameReceived`, through `CanAddRef()`, `AddRef()` and `Release()`.

```cpp
if (data->CanAddRef()) {
    data->AddRef();
    processing_queue_.push(data);
    // Later, after processing
    data->Release();
}
```